**Q: I noticed tabs disappearing while Claude Code was working with my browser through Claude in Chrome. Is it supposed to close tabs?**

Yes, for tabs that it opened itself. Claude Code 2.1.221 (August 4, 2026) changed Claude in Chrome to close the browser tabs it opens once it no longer needs them. Two conditions define this cleanup: the tab is one that Claude in Chrome opened, and Claude in Chrome has finished with it. If Claude opens a page to look something up and that tab vanishes after it moves on, you are seeing the intended behavior from that release and not a browser glitch.